**A zero that the app never earned**

Some eval cases end with no answer to grade because the API call failed. Recording such a case as `grade: 0` makes the failure look like a wrong answer from the Claude app. To learn how a new runner treats this situation, cause an API error deliberately ahead of the full run and read what lands in the results. The right entry for a failed call is `status: error`.